Capping the length of fetched pages has a side effect on a self-hosted Claude Managed Agents server. The cap is `web_tools.max_content_tokens`, the most tokens of one page that `web_fetch` returns to the model, and it is unset by default. Giving it a value counts as setting a `web_tools` key, and any such key changes whether `web_search` and `web_fetch` are available by default. The setting affected is `web_tools.enabled` (`CMA_WEB_TOOLS__ENABLED`): `false` by default when no other `web_tools` key is set, `true` by default once one is.